The `tool_use` block, which carries Claude's tool call, opens every forced response in the Claude API. A response is forced when `tool_choice` has type `tool` or `any` on a model that accepts those types, such as Claude Opus 5. No explanation comes ahead of the block, and a prompt that requests one does not change that. According to Anthropic's testing, the missing explanation doesn't appear to reduce performance. Claude Opus 5.6 and 5.5, Sonnet 5.6 and 5.5, Fable 5.2 and 5.1, and Mythos 5.2 and 5.1 return a 400 error for these types instead.